**Q: In Token Weather's little block chart, a full-height bar doesn't mean my context window is full, does it? I assume the bars are scaled against each other.**

That's correct. In the Token Weather mod for Claude Code (anthropics/claude-code-playground), the chart's bars are relative to the fullest turn shown. The chart covers the last 12 turns, and this scaling makes growth in context use visible even at low fill. The percentage is the absolute figure: tokens used over the context window.

This sample band shows the difference:

```text
 ☂  Showers  67% of context  134.4k / 200k   last turns ▁▂█  ▲ +98.3k last turn
```

The last bar is a full block because that turn is the fullest of the three shown, yet the window is 67% used.